**I'm writing the runbook for whoever takes over checking our Access Transparency log. What has to be provisioned before the first run?**

List three prerequisites for Anthropic's transparency log, the beta, append-only signed record of Access Transparency events that you read through the Compliance API:

1. **A Compliance Access Key** carrying the `read:compliance_activities` scope. It is the key and scope that the Activity Feed uses.
2. **The organization's UUID**, copied from the Organization page in the Claude Console. It must not come from the API you are verifying, because this value is what makes a checkpoint yours.
3. **Durable storage for the last verified checkpoint.** A checkpoint is the signed statement that commits to every log entry so far. Keeping one lets later runs show that the log has stayed consistent since you started watching.